**A component that receives no proxy from the app**

Pinning a proxy through `egressProxyUrl` or `egressProxyPacUrl`, or configuring one in the OS, does not cover everything associated with Claude Desktop on 3P. Among the things left out is a security sensor placed in Claude's virtual machine. For an endpoint detection and response (EDR) sensor there, the app supplies no proxy configuration at all.